Telling Claude in an Outlook chat that drafts should sound less formal may bring up a card with replacement text beside the text it would replace. The proposal covers a single line of the Writing style field, or a single sentence when the line is long, and nothing is saved without the user's permission. No sent mail is read as a result of the proposal or of accepting it. Users of Claude for Outlook, part of Claude for M365, can stop these proposals by turning off "Let Claude suggest improvements" under Instructions in Settings.